Grade level, strand, standard, learning objective, lesson structure and any texts used: these are the details Claude is instructed to confirm about an English language arts lesson that arrives as an upload or a link. The strand is reading, writing, or a combination of the two. Confirmation comes only after Claude has read the file or fetched the URL. The same checklist serves Scenario B (upload) and Scenario B2 (URL) in the ELA reference of Anthropic's `k12-lesson-differentiation` skill.